A Monitor watch is a kind of background work that keeps a non-interactive Claude Code run (`claude -p`) open after Claude's turn. The run waits until the watch times out or until the 10-minute background-work cap ends the wait, whichever comes first. By default, a watch times out five minutes after Claude starts it. During the wait, Claude keeps responding to what the watch reports.